"Delete data" in Claude Duet doesn't remove your saved logins, the website usernames and passwords that Claude and Claude Duet share for signing in on your behalf. It turns off "Always allow," the mode that lets Claude sign in without asking, for all of them, so Claude asks before using them again. To delete a login, select "Remove" in Settings > Capabilities > Saved logins. The feature is in beta and rolling out gradually on Pro, Max, and Ultra plans in the US.